**I'm building my first Contact Center App with the Zoom Apps SDK. What are the basic steps, and how should I key the data I save?**

Key it by `engagementId`. The partner-built Zoom plugin for Claude, in the anthropics/knowledge-work-plugins repository, has a samples validation summary in its contact-center skill, and that summary lists four confirmed lifecycle steps for a Zoom Contact Center App built on the Zoom Apps SDK:

1. Configure capabilities.
2. Query the engagement's context and status.
3. Subscribe to engagement change events.
4. Persist state by `engagementId`.

So the app both asks for the engagement's context and status and listens for events when the engagement changes, and whatever it stores is filed under the engagement's identifier.